**Glossary: terms found in a Claude Messages API response**

**`content`.** What Claude produced, returned as an array of blocks, for example `[{"type": "text", "text": "Hello!"}]`. Requests are more flexible: there, a message's `content` may be a plain string or an array of blocks.

**`id`.** The identifier of the response, such as `msg_01XFDUDYJgAACzvnptvVoYEL`.

**`model`.** The model named in the response, for example `claude-opus-5-6`.

**`role`.** Set to `"assistant"` in a response.

**`stop_details`.** An object that accompanies a refusal and names the policy category that triggered it. Every model includes it when `stop_reason` is `"refusal"`.

**`stop_reason`.** Why the response ended. `"end_turn"` is one value and `"refusal"` is another.

**`stop_sequence`.** A top-level field that sits beside `stop_reason`. It is `null` in a simple greeting exchange like the one that produced the `"Hello!"` block above.

**`thinking` and `tool_use` blocks.** Two block kinds that can appear inside `content`. During tool use, they have to return to the API in the `assistant` message exactly as they arrived, so code that continues a conversation keeps the whole array unchanged and does not extract only the text.

**`type`.** At the top level of the response, the value is `"message"`. Blocks inside `content` have their own `type`, such as `"text"`.

**`usage`.** An object with two token counts, `input_tokens` and `output_tokens`. A request saying "Hello, Claude" to `claude-opus-5-6` reported 12 and 6 in one sample exchange.